**Q: After every change Claude Code makes, I go through the same checks by hand, and honestly it's getting tedious. Is there a way to have Claude do more of that checking itself?**

The Claude Code team recommends encoding those manual steps as a skill, written in a SKILL.md file, so Claude can check more of its own work end-to-end. This improves the verification step of the loop, the point where Claude checks what it has done before responding. According to the team's June 2026 article on loops, the setup should include tools or connectors that let Claude see, measure or interact with the result. The team adds that the more quantitative the checks are, the easier it is for Claude to self-verify.